Telling an AI system what you need in a way that works is a skill, and the 4D Framework for AI Fluency gives it a place among its four competencies. Effective communication with AI systems is called Description. In Claude Academy's AI Fluency for K-12 Educators course, it appears as one half of the Description-Discernment loop, the loop concerned with everyday interactions rather than with higher-level decisions about when to use AI.